**Q: Doing a cleanup of dead model strings in our Claude API codebase. Do `claude-mythos-5` and `claude-fable-5` belong on my delete list as retired?**

Neither is retired. Claude Mythos 5 and Claude Fable 5 are older versions, and both can still be called, so those strings aren't dead. They are also the correct IDs whenever someone asks for "mythos 5" or "fable 5" by name.

What they shouldn't be is the starting point for anything you build next. For new work, the preferred model over both is Claude Fable 5.2, `claude-fable-5-2`. Note that this one ID is the recommendation for the older Mythos as well as the older Fable. In your cleanup, label the two strings "older, still served" and make `claude-fable-5-2` the value that new code picks up.